**Question: What's the TypeScript pattern for blocking my script until a Claude message batch is done?**

Poll the batch. Call `client.messages.batches.retrieve` with the batch's `id` in a loop, and stop when `processing_status` equals `"ended"`. Here `messageBatch` is the object that `client.messages.batches.create` returned:

```typescript
let batch;
while (true) {
  batch = await client.messages.batches.retrieve(messageBatch.id);
  if (batch.processing_status === "ended") break;
  await new Promise((resolve) => setTimeout(resolve, 60_000));
}
```

The 60-second pause is an example interval, not a requirement. The Message Batches API works asynchronously, with most batches finishing within 1 hour and a maximum of 24 hours, so the script may stay in this loop for a long time. The value to compare against is exactly `"ended"`.